The `organization_ids[]` filter on the Compliance API Activity Feed does not give a parent organization key access to copies, the per-organization duplicates of sign-ins, sign-outs, and some setting changes. A key for the parent organization never returns copies, with or without that filter. With such a key, the original activities are read by leaving `organization_ids[]` out of the request. A key restricted to one organization behaves differently and returns the copies made for that organization.